A superseded widget, in the MCP App supersession pattern for Claude, is a copy that has seen a younger sibling on the `BroadcastChannel` shared by the widget's instances. The widget marks itself superseded and does three things: it greys out its UI, it disables its buttons, and it short-circuits all calls that mutate model context (the data a widget makes available for Claude to read) or inject messages.